**Side by side: the SDK tool runner and your own async loop**

Developers who move to async tools on the Claude Messages API often start from the SDK's tool runner. Async tools let you answer a slow custom tool with a running result (`status: "running"` on the `tool_result`) and follow up later. They are unrelated to Python's `@beta_async_tool` and `AsyncAnthropic`.

| Need | Tool runner | Loop you write |
| --- | --- | --- |
| Send a running result | A tool function can't return one | You build the `tool_result` block |
| Answer Claude's `wait` call | Replies with an unknown-tool error, such as `Error: Tool 'wait' not found` | You answer the call when a result is ready |

Only the right-hand column works, so the loop calls the Messages API directly. Three details then become your job.

**Exit condition.** This familiar Python header is wrong for async tools:

```python
while stop_reason == "tool_use":
```

Claude can end its turn while a call is still running, and this loop would stop, as would one that breaks on `end_turn`. Track the running calls. When one finishes after the turn has ended, send its result in a new `user` message.

**Retries.** The SDK client retries twice by default. A brief API overload can use up those retries in seconds and end the loop, and a `finally` block that cleans up then cancels work in progress. Raise the setting, for example to `max_retries=10`.

**SDK version.** Install the latest release. It has the types for `status` and for the wait tool entry, `{ "type": "wait_20261101", "name": "wait" }`, which an older release may not have.